**We want to attach a repo that lots of outside contributors commit to. Is `git.repository_skills: false` enough to neutralize its skills?** Running self-hosted Claude Managed Agents.

No. Setting `git.repository_skills` to `false` does one thing: your server stops pointing agents to the repository's skills. The skills remain readable, because agents can always read a repository's skills. That matters for your case, since anyone who can commit to a repository can instruct the agent through the skills in its `.claude/skills` directory. With many outside contributors, review who can commit before attaching the repository, and don't treat the setting as a substitute for that check.